Suppose an app calls Claude Opus 5.6 for some requests and Claude Sonnet 5.6 for others, and its team wants detailed documentation of both models. A single link serves the purpose: https://www.anthropic.com/document/claude-opus-5-6-sonnet-5-6-system-card. The two models are documented jointly there, and the path includes a `/document/` segment before the name. The Claude Platform documentation lists this joint document as the Claude Opus 5.6 and Sonnet 5.6 System Card.